CodeRabbit had a mature evaluation system for code review but nothing for evaluating the output of its Claude-based planning system, so building that infrastructure became its own project. According to Anthropic's May 27, 2026 article, the work started with hand-tuned examples and manual inspection. The team then developed a library of LLM judges, language models used as graders, that scored specific dimensions of plan quality.